Copy as image, Download and Save as artifact are the three ways to keep one of Claude's custom visuals, the inline diagrams and charts that aren't saved automatically. Copy as image grabs a static snapshot for notes, slides or a quick paste. Download saves the visual as an .svg or .html file. Save as artifact converts it into an artifact that can be kept, published and iterated on over time. Custom visuals are in beta on web and desktop.